**My generic Compliance API pager reads `has_more`, but the session responses don't contain that field. How do I know when I've reached the end?**

Look at `next_page` there. The local and remote session endpoints return `next_page`, the token for the following page, without any `has_more`. You are finished when `next_page` is `null`.

Sessions are the exception. The Compliance API has two pagination schemes, cursors (`after_id` and `before_id`) and page tokens (`page`), and both otherwise return `has_more` as the stop signal. A generic pager needs two exit conditions: `has_more` being `false` on most paginated endpoints, and a `null` `next_page` on the session endpoints.